`samples.md` is a reference file in the team-chat skill of the Zoom plugin, a partner-built Claude plugin in Anthropic's knowledge-work-plugins GitHub repository. Its full path is `partner-built/zoom-plugin/skills/team-chat/references/samples.md`. The file, titled "Sample Applications Analysis", examines 10 official Zoom Team Chat sample applications and extracts their patterns and best practices. Its overview table gives each sample's language, complexity and best use, and every one of the 10 entries lists Node.js as the language.